**The Enterprise Frontier Safeguards card on a workspace**

**Enterprise Frontier Safeguards** is a card on a workspace's Data retention page in the Claude Console. Selecting any other card and saving takes your customer-owned Amazon S3 bucket off that workspace. Once a workspace stops sending Sealed Safety Data to your bucket, it leaves Enterprise Frontier Safeguards (EFS), which is in beta. Check which card you pick in its place: **Anthropic managed** turns Anthropic Human Review back on by default.